**Can my deployed agent keep answering messages while a slow tool call is still running? And would changing that affect a run that's already going?**

In Claude Managed Agents (beta), the `async_tools` parameter of the Update Deployment endpoint, `POST /v1/deployments/{deployment_id}`, governs this. It determines whether the agent in future sessions can continue working and respond to messages while its tool calls run. A change applies from the next run.

With `enabled`, the request fails with a 400 error if any model that the agent can use does not support async tools. The parameter cannot be null, so omit it when you want to keep the current setting. In a deployment object, the off state appears as `"async_tools": {"type": "disabled"}`.